To catch hung jobs, a subtitle-localization service wrote a watchdog that gives up on any agent session silent for three minutes. Since moving to Kubernetes, it has been killing feature-length jobs at about the one-hour mark.

Those jobs were probably healthy. In self-hosted Claude Managed Agents on Kubernetes or Docker Compose, the sandbox where the agent works is stopped after about 1 hour, even mid-turn. The turn then resumes in a fresh sandbox, and the client receives no event announcing the switch, so the watchdog has nothing to listen for.

The new sandbox usually starts within about 6 minutes on Kubernetes and about 2 minutes on Docker Compose. A three-minute threshold is too tight for Kubernetes. The team should set it comfortably above 6 minutes, remembering that these figures are usual times and not guarantees.